A moving company's quote chatbot runs on Claude and is scored on several metrics per eval case. The subagent asked to suggest improvements cannot tell whether the piano-on-the-third-floor case is newly broken or has failed since the start, nor which metric is dragging it down.

Eval hill-climbing answers both questions by giving this analyzer subagent two score files, each cut down to the rows of the train split (the cases open for analysis). The train rows of `results.jsonl` show every metric's score for each case. The train rows of `trajectory/scores.tsv` show how each case has moved across all prior rounds. The first file reveals which metric is weak on the piano case, and the second reveals its history. Rows for held-out test cases are filtered out of both files before the handover.